**Q: Zoom Video SDK for Web: when the shared screen gets resized, the direction value for the sending side is `'sent'`, right?**

No, the value is spelled `'sended'`. The event is `share-content-dimension-change`, which fires when share dimensions change. According to the events reference in the partner-built Zoom plugin for Claude (anthropics/knowledge-work-plugins), its payload has a numeric `width`, a numeric `height` and a `type` that is either `'received'` or `'sended'`:

```typescript
client.on('share-content-dimension-change', (payload: {
  width: number;
  height: number;
  type: 'received' | 'sended';
}) => {});
```

A comparison against `'sent'` matches neither listed value, so write `payload.type === 'sended'` when you need to handle the sending direction and `payload.type === 'received'` for the other one.